**`owner/*` as the one API route to dropping unlisted access**

Adding `owner/*`, the write access entry for every repository that the GitHub App reaches in a GitHub organization, has a side effect on a Claude Tag Bundle. It drops access to the repositories that the GitHub App stopped reaching in that organization. That is the single exception for access that the repository lists leave out. The rest of it, such as access to a personal account's repositories, survives even when both lists are cleared and must be changed in claude.ai. This applies to the Claude Tag API, in beta for Claude Enterprise organizations only.